A developer is building an assistant for insurance adjusters. Most requests are quick questions about one claim, but now and then an adjuster hands over hundreds of claim files. She has switched on staged background processing and wonders how the agent will know which requests call for it.

With dynamic workflows in Claude Managed Agents, an agent can run many agents in phases as a background workflow run. Setup has two parts. One is the configuration:

```
multiagent: {type: "multiagent_20261001", workflows: {type: "enabled"}}
```

The other is a line in the system prompt that tells the agent when to start a workflow run. The prompt is the `system` field of the agent, a top-level field on `POST /v1/agents`. For this product, the line would describe the situation that deserves a run, such as a request covering hundreds of claim files.